Jonas has prepared the namespace, the secrets and the settings file for running Claude agent sessions on his Kubernetes cluster. His deployment script should not move on until the install is actually up, and he wants a quick sign of health afterwards.

Claude Managed Agents self-hosted sandboxes install from the published `cma-sandboxes` Helm chart:

```sh
helm install cma oci://us-docker.pkg.dev/anthropic-public-registry/sandboxes/charts/cma-sandboxes --version <version> --namespace cma -f cma-values.yaml --wait
kubectl -n cma get sandboxwarmpool cma-sandbox
```

`<version>` is the release's version and `cma-values.yaml` is his settings file. The `--wait` flag holds the command until the dispatcher pod is ready, which is the pause his script needs.

The second command shows the warm pool, the sandbox pods kept ready ahead of sessions. READY should reach 2 on the upstream Agent Sandbox controller. On GKE it stays 0, because the pool is empty there and each session's sandbox is created when its first work item arrives.